**Design note: how a selection reaches the clipboard in Claude Code fullscreen rendering**

Mouse support in the Claude Code CLI's fullscreen rendering (a research preview) has a side effect. Once Claude Code captures mouse events, the terminal no longer performs its own copy-on-select. The highlighted text belongs to Claude Code rather than to the terminal's selection buffer, which leaves tmux copy mode, Kitty hints and similar tools with nothing to act on. This is the most common source of friction, particularly over SSH or in tmux.

Claude Code therefore writes the selection to the system clipboard itself. A local session uses a native tool:

- macOS runs `pbcopy`.
- Linux runs `wl-copy` on Wayland, or whichever of `xclip` and `xsel` is installed on X11. Both the clipboard and the PRIMARY selection are written, so middle-click paste works.
- Windows and WSL run PowerShell `Set-Clipboard`.

Other environments change the route. Inside tmux, the text also goes to the tmux paste buffer. Over SSH, Claude Code falls back to OSC 52 escape sequences. Inside GNU screen, long selections are copied to the clipboard too. Before v2.1.219, a selection longer than roughly 570 characters made GNU screen print base64 text into the window instead.

The SSH route depends on the terminal, because some terminals block OSC 52 by default. iTerm2 blocks it until you turn on Settings → General → Selection → Applications in terminal may access clipboard, and running `/terminal-setup` in iTerm2 enables that for you.

After every copy, Claude Code prints a toast that names the path it used.